**Turning 1M context off, and gaining it in fast mode**

Disabling 1M context window support in Claude Code is the job of the environment variable `CLAUDE_CODE_DISABLE_1M_CONTEXT`. It appeared in the release where Opus 4.6 in fast mode gained the full 1M context window, version 2.1.50. That version also let LSP servers be configured with `startupTimeout`, and it gave users a way to see every configured agent from the command line with `claude agents`.